**Q: Writing a runbook. In what order do components come back after a database restore on self-hosted Claude Managed Agents, given that paused agents must stay paused?**

Bring things up in stages:

1. Start only the servers.
2. As an administrator, pause the agents again and redo later changes such as forced stops, archives and deletes.
3. Copy the `/workspace` files of sessions you just archived and of sessions newer than the backup.
4. Note your usual workspace retention value, then set it to `0` (`CMA_SANDBOX_WORKSPACE_KEEP` in `.env`, or `dispatcher.retentionDays` in each sandbox values file).
5. Start your workers, then sandboxes.
6. Start a session with an agent that isn't paused. If it can run a command, start the applications that call the server.

Those applications are always last, after the test session succeeds.